**Q: So Claude gave me a SQL query that looks plausible, but I'm honestly shaky on SQL. What's a quick way to see what it does on my SQLite file?**

Run it and look at the rows. The Claude Cookbook guide "Text to SQL with Claude" (September 23, 2024) tests the SQL that `claude-sonnet-5-5` generates by executing it against the SQLite database. Its Python helper `run_sql(sql)` opens a connection, passes the query to pandas with `pd.read_sql_query`, closes the connection and returns the result:

```python
import sqlite3
import pandas as pd

DATABASE_PATH = "data/data.db"

def run_sql(sql):
    conn = sqlite3.connect(DATABASE_PATH)
    result = pd.read_sql_query(sql, conn)
    conn.close()
    return result

result = run_sql(sql)
```

In the guide, the query generated for the Engineering department's employees returned a table of 20 names.